**Interviewer's Guide: Screening a Claude API Integration Engineer**

Each prompt below comes with what a strong answer covers and what should prompt a follow-up.

**Ask: "Explain MCP to a product manager."**
*Listen for:* Model Context Protocol is an open protocol that offers a single, unified way of linking AI models to varied tools and data sources. Good candidates may reach for the comparison to a USB-C port for AI applications. They should add that it lets AI systems access external resources in a standardized manner and hold consistent context from one interaction to the next.

**Ask: "We have an MCP server for warehouse stock. Must we write an MCP client to use it from the Messages API?"**
*Listen for:* No. The MCP connector, a Claude API feature, connects to MCP servers directly from the Messages API and supports features such as tool calling.
*Follow up if:* the candidate treats the connector and the protocol as one thing, or leaves out that the connector is in beta.

**Ask: "In a RAG system, who retrieves the documents?"**
*Listen for:* In retrieval augmented generation, where fetched documents are passed into the model's context window, the model is not necessarily the party doing the fetching. It can be, when it is given tool use and a retrieval function.
*Follow up if:* the answer is "always the model" or "never the model."

**Ask: "Our warehouse chatbot feels slow. What do you examine?"**
*Listen for:* a definition of latency as the delay from submitting a prompt to receiving the output, and an awareness that it is crucial for chatbots, real-time applications and interactive experiences. A complete answer lists model size, hardware capabilities, network conditions, and the complexity of both prompt and response as possible influences.